An existing Claude Managed Agents client may need changes before its agent can keep working during tool calls. The client must respond to each call that needs its confirmation or result as that call's event comes in. If one of the tools makes a payment, runs a deploy or takes a similarly risky step, working out safe use ahead of building is especially important. Both points apply to sessions that enable async tools, which are in beta.